With no configuration of the level, Claude Desktop on 3P (third-party deployments) uses `error` as the lowest level for exporting the application's own events. An administrator can lower the threshold to `warn`, `info` or `debug`, or pick `off`, which has the side effect of taking away users' ability to rate Claude's responses. This threshold concerns the desktop application itself, apart from Code sessions and tasks. It is controlled by `otlpDesktopLogLevel`, called "Desktop telemetry export level" and supported from version 1.9255.0.